**Decision guide: where your workload's identity token comes from**

Workload Identity Federation (WIF) lets a workload call the Claude API by presenting a signed JWT from an identity provider you already operate, which Anthropic exchanges for a short-lived access token. Match your platform to its token source:

| Where the workload runs or gets its identity | Token to present |
|---|---|
| AWS | STS web identity token, or EKS projected service-account token |
| Google Cloud | Google-signed identity token from the metadata server |
| Microsoft Entra ID | Managed Identity through IMDS, or Entra Workload ID on AKS |
| GitHub Actions | The Actions OIDC token in a CI workflow |
| Self-managed or on-premise Kubernetes | Projected service-account token |
| Okta | Service application using the client-credentials flow |
| SPIFFE | JWT-SVID from SPIRE or another conformant issuer |
| Idira Secure Workload Access | SPIFFE JWT-SVID |

Next, decide how the token reaches the exchange.

When the platform writes the token to a file, point `ANTHROPIC_IDENTITY_TOKEN_FILE` at it. The Anthropic SDK opens that file anew for each exchange, so rotated projected tokens are picked up automatically. Kubernetes service-account tokens are an example, and they rotate well before their `exp`.

When your own code asks the identity provider for tokens, obtain a fresh JWT per exchange. Tokens with a `jti` claim are single-use by default, and resending a cached one fails with `jti_reused`. This most often happens inside a retry loop.